On four platforms, the listed route to citable `search_result` blocks for Claude is the Messages API alone, with no Managed Agents listing beside it. Any model can be used there, and the blocks go in a tool result or a user message. The group is made up of Microsoft Foundry, Claude Models on Google Cloud (Google managed), Amazon Bedrock and Amazon Bedrock (bedrock-runtime). The Anthropic managed Google Cloud offering is separate and lists both APIs.